**My authorization server already handles S256 PKCE for my Claude connector. Is there anything I have to publish about it?**

Yes. Supporting S256 is one requirement, and announcing it is a second one that comes from the MCP authorization spec. The authorization server behind your remote MCP server must include this entry in its metadata:

```json
"code_challenge_methods_supported": ["S256"]
```

The entry lets spec-compliant clients confirm that PKCE (RFC 7636) is supported before they begin the OAuth flow. It belongs in the authorization server's own discovery metadata, which is a different document from the protected resource metadata that describes your MCP server. Claude itself sends a `code_challenge` with `code_challenge_method=S256` on every authorization request, so the advertised method should match what your server really accepts.